The marketing analyst at a furniture retailer wants a dashboard showing every text-message campaign on the company's Zoom Phone account, with a detail view for any one of them. Her developer needs to know which permissions the two calls require. The granular scopes reference in the Zoom plugin for Claude (`skills/oauth/references/granular-scopes.md` under `partner-built/zoom-plugin` in anthropics/knowledge-work-plugins) pairs each Zoom API endpoint with its OAuth scopes, and it gives these two endpoints different ones:

```
List SMS campaigns:   phone:read:list_sms_campaigns:admin
                      phone:read:list_sms_campaigns:master
Get an SMS campaign:  phone:read:sms_campaign:admin
                      phone:read:sms_campaign:master
```

Both are read scopes, but the listing call uses the plural resource `list_sms_campaigns` and the single-campaign call uses `sms_campaign`. The dashboard calls both endpoints, so the developer plans for one scope from each pair.